Home buyers paste inspection reports into a real estate app and ask Claude, through the Claude API, how serious the problems are. Some reports say nothing about the roof, yet the summary rates its condition. The developer wants a clear statement in those cases instead of a guess.

One prompt pattern handles this by permitting uncertainty and supplying the exact fallback phrase to use:

```text
Analyze this home inspection report.

<report>
{{REPORT}}
</report>

Focus on the roof, wiring, and foundation. If you're unsure about any aspect or if the report lacks necessary information, say "I don't have enough information to confidently assess this."
```

The instruction covers two cases: Claude being unsure, and the report missing what is needed. Explicit permission to admit uncertainty can drastically reduce false information, known as hallucination. It does not eliminate it, so buyers should validate critical findings before a high-stakes decision such as a purchase.